Putting a restriction on one entry point doesn't settle whether an offering is non-promptable, a Claude Platform classification that requires product-enforced limits. If the limit lives in the web app and the product's own API lacks it, the offering might still be promptable. Searching for such alternate paths to Claude that bypass the limit is the guardrail named "check for workarounds."